A startup's code-review agent needs to call GitHub from shell commands. Its developer runs a self-hosted Claude Managed Agents server and bakes the token into the sandbox image, having read in the hosted guides that the placeholder approach doesn't work with self-hosted sandboxes.

That workaround isn't needed. The approach is the environment variable credential: the sandbox holds only a placeholder, and a proxy puts the real secret into requests to the hosts that the credential lists. The "not supported with self-hosted sandboxes" statement applies to the hosted service. A server that you run yourself does accept these credentials.

One condition applies: the proxy, called the egress gateway (`cma-egress`), has to be on. It ships in the release archive and is off by default. Once it runs, sandboxes reach the internet only through it, and it connects only to hosts in the server's `egress.allowed_hostnames` setting.